**Briefing: Traceability in Comps Sheets Built with the comps-analysis Skill**

**Subject.** The comps-analysis skill in the market-researcher plugin of Anthropic's financial-services GitHub repository instructs Claude on building comparable company analyses. According to the repository's README, its agents draft work product for review by a qualified professional. Several of the skill's rules let a reader trace each number.

**Groundwork.** Tracing begins before any cell is filled, when the data source of each number is mapped. At the same stage the units are standardized (millions or billions), the period is chosen (last-twelve-months, or LTM, figures smooth seasonality and quarterly figures reveal trends), and the peer group is limited to truly comparable companies with similar business model, scale and geography.

**One entry per input.** Under the cross-reference rule, flagged critical, raw data is never entered a second time. Valuation multiples must draw on the operating metrics section, so revenue held in C7 is the cell that the EV/Revenue formula cites.

**Required notes.** The notes and methodology section has four parts. Data sources and quality covers origin, period and verification, and it favors the S&P Kensho, FactSet and Daloopa MCP sources when available because they offer better accuracy and traceability. Valuation methodology covers the Enterprise Value calculation, the growth rates and any adjustments. Analysis framework covers the thesis, the most important metrics and how to interpret the statistics. Key definitions is the remaining part.

**What gets defined.** The EBITDA calculation method is recorded, and the skill names two: Gross Profit + D&A, or Operating Income + D&A (depreciation and amortization). Free Cash Flow is given as Operating CF - CapEx. Special metrics like Rule of 40 and FCF Conversion are explained, as are time periods, including LTM and the CAGR calculation periods.